For a history teacher's worksheet generator, each handout should quote the article that Claude read and print its address in the footer. The developer currently scrapes both out of Claude's prose with regular expressions.

The Claude API already returns them as structured data. The web fetch server tool answers with a `web_fetch_tool_result` block, whose `tool_use_id` matches the `srvtoolu_`-prefixed `id` of the `server_tool_use` call. Its `content` has type `web_fetch_result` and holds the `url` plus a nested `document`. For a text article, the words sit in that document's `source.data`:

```json
{
  "type": "web_fetch_tool_result",
  "tool_use_id": "srvtoolu_01HxbWnMRmbWyMfUtJKC45rA",
  "content": {
    "type": "web_fetch_result",
    "url": "https://example.com/article",
    "content": {
      "type": "document",
      "source": {
        "type": "text",
        "media_type": "text/plain",
        "data": "Full text content of the article..."
      }
    }
  }
}
```

The footer reads `content.url`, and the quotation comes from `content.content.source.data`.